**When Salesforce describe's picklist values are too broad**

A caller who needs the picklist values for a specific record type cannot rely on Salesforce's describe call, because describe returns the unscoped union. Scoped values require a record type ID, and for the master record type that ID is `012000000000000AAA`:

```
GET /ui-api/object-info/{type}/picklist-values/012000000000000AAA
```

Any other record type's ID fills the same position in the general form, `GET /ui-api/object-info/{type}/picklist-values/{recordTypeId}`, which the Salesforce plugin in Anthropic's claude-tag-plugins repository lists in its API reference.